**`search_result_location`: a seven-field citation object**

`search_result_location` objects are the citations that the Claude Messages API attaches to answer text drawn from a `search_result` block, the content block that holds your own retrieved text. Each object has seven fields. `type` is fixed to the string `"search_result_location"`. `source` and `title` name the document, `cited_text` quotes it, `search_result_index` picks the result, and `start_block_index` with `end_block_index` mark the cited blocks. Citations are off by default and need `"citations": {"enabled": true}`.

```json
{
  "type": "search_result_location",
  "cited_text": "Bike rentals must be returned by 6 p.m.",
  "source": "kb://article-1234",
  "title": "Rental Rules",
  "search_result_index": 0,
  "start_block_index": 0,
  "end_block_index": 1
}
```